**Finding a topic in "Claude with Amazon Bedrock" when it appears in more than one module**

Several subjects in this Claude Academy course turn up in more than one module, which can send a learner to the wrong lesson.

**Structured data.** Working with the API has a lesson named "Structured data", placed after controlling model output. Tool use has a separate one, "Structured data with tools", which sits between batch tool use and flexible tool extraction.

**Multi-turn conversations.** The plain version is in Working with the API, next to making a request and system prompts. The version with tools belongs to Tool use, after the lessons on handling tool use responses, running tool functions and sending tool results.

**Defining tools.** Tool functions and JSON Schema for tools are taught in Tool use, as are adding multiple tools and the text editor tool. "Defining tools with MCP" is in the Model Context Protocol (MCP) module, alongside the server inspector, resources and prompts.

**MCP servers.** A learner looking for "Enhancements with MCP servers" will find it under Agents and not in the MCP module. It follows "Claude Code in action" and precedes parallelizing Claude Code, automated debugging, Computer Use, how Computer Use works and qualities of agents.